An engineer at a mobile app agency notices that Claude seems configured differently in two Slack channels, one for releases and one for design. He keeps a spreadsheet of what he believes was set up, and it doesn't explain the gap.

The Claude Tag API can answer this directly. It is a beta available only to Claude Enterprise organizations. Its first debugging step is to read what applies in a channel, which shows each setting along with where that setting comes from. He reads it for both channels, compares the results, and uses the origin of each differing setting to see where to look.

The requests carry an Enterprise Admin API key in the `x-api-key` header and the beta header:

```text
anthropic-beta: experimental-claude-tag-2026-10-21
```

If a stored channel ID returns `404`, he can find the channel by Slack's own IDs to get the current one.